Release notes cannot tell an organization which changes matter for it, according to Anthropic, yet the organization's rollout plan depends on knowing what has changed and what matters most. By Anthropic's description, changes arrive often: every month Claude ships across four areas, namely chat, Cowork, Claude Code and the Claude Platform. That gap was the reason Anthropic gave for its webinar "Claude Rearview Roadmap Review: November 2026".